A fully Console-free setup is not available for an Amazon S3 bucket that holds a workspace's Sealed Safety Data. Someone with the Organization Admin role has to get the setup file in the Claude Console. For the work of registering, checking, and attaching the bucket, teams that prefer scripts or that manage many workspaces can turn to the Admin API. Both parts belong to customer-owned storage, which is offered within the Enterprise Frontier Safeguards beta.